**Q: In the Anthropic C# SDK I see `Anthropic.Models.Beta` and `Anthropic.Models.Beta.Messages`. What is the shorter one for?**

`Anthropic.Models.Beta` holds the shared beta constants of the official C# SDK for the Claude API. Import it when you need those constants:

```csharp
using Anthropic.Models.Beta;
```

The similarly named namespaces serve other purposes. `Anthropic.Models.Beta.Messages` contains the types for beta message endpoints called through `client.Beta.Messages.*`, such as `BetaMessage` and the beta `MessageCreateParams`. `Anthropic.Helpers.Beta` contains beta helper utilities, including `BetaToolRunner` for automatic tool execution loops. When what you want is a shared constant and not a message type or a helper, `Anthropic.Models.Beta` is the place to look.